**Changing more than one setting in the same write**

A Claude Code plugin script sometimes has to change its iteration count and its status together in a `.claude/plugin-name.local.md` settings file. Both substitutions can run in one pass by stacking `-e` expressions, with the result written to a temporary file and moved over the original. This is the multiple-field update shown by the plugin-settings skill of the plugin-dev toolkit (`anthropics/claude-plugins-official`).

```bash
TEMP_FILE="${FILE}.tmp.$$"
sed -e "s/^iteration: .*/iteration: $NEXT_ITERATION/" \
    -e "s/^status: .*/status: $NEW_STATUS/" \
    "$FILE" > "$TEMP_FILE"
mv "$TEMP_FILE" "$FILE"
```